**The self-hosted Agent Proxy and data sent to Anthropic**

The self-hosted Agent Proxy for Claude Code runs inside your own network, yet part of the data from your sessions' requests still reaches Anthropic. That data includes three kinds of traffic. API calls cover model calls, claude.ai connector calls, token redemption, and the session's transcript of what Claude reads and writes. Checks are descriptions of requests, which the proxy sends before forwarding them. Relayed GitHub traffic applies to sessions that use Anthropic-managed git.